An omitted `toolset_name` is enough to defeat a rule written as "deny if the name matches and the toolset matches" in an Inference hooks AI security server, which Claude Enterprise organizations run to allow or deny Claude's tool calls. Joining the conditions with "or" closes that gap, so that one match denies. A check that doesn't depend on labeling at all looks through every argument of the call for sensitive content; those arguments are the `input` field of each `tool_use` block.